Core Maintainer sponsorship is the exceptional way to back a Model Context Protocol (MCP) Specification Enhancement Proposal (SEP). The Core Maintainers agree to sponsor the SEP and designate one Core Maintainer to represent them. That person consults the relevant working groups, and no separate working group approval is required. In general the Core Maintainers will not sponsor SEPs, and the usual case for this path is a proposal that comes from the Core Maintainers directly.